A backend developer at a small logistics company works in Claude Code most of the day. Her team tracks code quality in Codacy, and she wants to look up open issues and adjust the project's setup from the tool she already has open.

The Codacy plugin, listed in the Claude marketplace, is built for this. It provides Codacy skills for Claude Code, and its listing names three jobs: query issues, enrich code reviews, and configure Codacy for your project. Those map onto her week directly. She can ask about issues, add Codacy data to pull request reviews, and shape the configuration to fit her repository. To get it, she opens the plugin's page at https://claude.com/marketplace/plugins/codacy and selects "Add to Claude", which opens in a new tab.